Oluwaseun coaches swimmers on dry-land technique over video, and his developer, Hana, wants each picture frame from an athlete's camera so that her code can save it or analyse it.

Raw video capture in the Zoom Video SDK for Linux takes two steps, according to the Zoom plugin's SDK architecture guide in anthropics/knowledge-work-plugins. Hana first implements `IZoomVideoSDKRawDataPipeDelegate` and overrides `onRawDataFrameReceived`, which receives each frame as `YUVRawDataI420`. She then subscribes that delegate to the athlete's video pipe, the object that carries another user's stream.

```cpp
class VideoCapture : public IZoomVideoSDKRawDataPipeDelegate {
    void onRawDataFrameReceived(YUVRawDataI420* data) override {
        // Save to file or process
    }
};

IZoomVideoSDKUser* user = /* from callback */;
IZoomVideoSDKRawDataPipe* pipe = user->GetVideoPipe();
pipe->subscribe(ZoomVideoSDKResolution_720P, new VideoCapture());
```

The subscription belongs inside `onUserJoin` or `onUserVideoStatusChanged`, which supply the user. `ZoomVideoSDKResolution_720P` is the resolution used in the example.